**In YMCA South Australia's risk assessment setup, does Claude write the assessments for the childcare sites?**

No. YMCA South Australia, a nonprofit operating across more than 65 locations, built a custom skill for its Children's Services risk assessments in which Claude acts as a reviewer. The skill reads a draft assessment, compares it to the legislation, and determines whether the controls are specific enough to that site. It returns coaching questions that address the gaps instead of a finished document. Regan Marshall, the organization's IT Manager, said this distinction mattered: Claude reviews the draft and coaches the site director on what to fix. In Marshall's words, "The director of the site still needs to do all the work; they have just been provided direction."